**New to this. I assumed /search in the AppFollow AI Toolkit plugin only looks an app up and stops there. Is that so?**

It goes further than a lookup. The search skill and the /search command in this Claude plugin find an app on the App Store or Google Play via the AppFollow MCP, and they also start tracking that app in AppFollow. After that, search hands structured app references to the toolkit's report skills, feedback-analysis and keyword-tracking. The first of those builds feedback reports, and the second follows keyword ranks over time.